If a single Claude response requests several shell commands through the Claude API bash tool, every request gets its own answer, and the answers travel together in the `user` message that follows. What ties an answer to its request is the ID of the `tool_use` block. In Python, where `content` is that block and `result` is the text the session produced, each answer is a `tool_result` shaped as `{"type": "tool_result", "tool_use_id": content.id, "content": result}`.